**Pitch Agent comps: what's in the output, and what format?**

In the Pitch Agent plugin for Claude, comps are handled by the comps-analysis component. It builds comparable company analyses, which the plugin's marketplace listing calls "institutional-grade"; that label is the listing's own claim. Three kinds of content go into the analysis: operating metrics, valuation multiples and statistical benchmarking. The result comes in Excel/spreadsheet format. Among the uses the listing names for comps-analysis is public company valuation, so valuing a listed company against its peers falls within its described purpose.